**My "newer than" check picked the wrong snapshot**

*I keep the latest Compliance API Security posture result with `a["evaluated_at"] > b["evaluated_at"]` in Python. Why would a string comparison ever misorder these?*

The strings don't all have the same length. A time in this response has either six fractional digits, as in `2027-02-09T09:00:02.417305Z`, or none. Compare that value with `2027-02-09T09:00:02Z`: as text, `Z` sorts after `.`, so the earlier time appears to be later. Parse first:

```python
from datetime import datetime

def parse(t):
    return datetime.fromisoformat(t.replace("Z", "+00:00"))

newer = parse(a["evaluated_at"]) > parse(b["evaluated_at"])
```

Apply the same function to the other times in the response, such as an attestation's `attested_at`.